**`/undo` and `/proactive`: two Claude Code aliases**

`/undo` became an alias for `/rewind` in Claude Code 2.1.108, released April 14, 2026. `/proactive` became an alias for `/loop` one day earlier, in Claude Code 2.1.105 (April 13, 2026). An alias is a second name for a slash command, so each of these names ran the command it pointed to:

```
/undo       → /rewind
/proactive  → /loop
```